A maker of farm-equipment repair software has one uploaded procedure pack per machine model and wants to know how many a single run can hold. The design puts two agents in the same session: a diagnostician with 320 packs and a parts specialist with 260, of which 120 also appear on the diagnostician's list.

In Claude Managed Agents (beta), these packs are skills, and a session supports at most 500 of them. For a multiagent session, the number that matters is the deduplicated set across every agent in the session, so a skill attached to both agents counts once. Here the total is 320 + 260 − 120 = 460, which fits, even though the two lists add up to 580.

The cap belongs to the session, so a third agent bringing more than 40 new skills would exceed it. Mounting more skills also lengthens sandbox startup.